**Does the self-hosted sandbox code for Managed Agents get compiled into the `ant` CLI? And what's the license?**

It stays out of the CLI. Although the code for self-hosted Claude Managed Agents sandboxes lives in the anthropics/anthropic-cli repository, nothing under `sandboxes/` changes `ant`. That directory is a Go module of its own, defined by `sandboxes/go.mod`, which keeps its dependencies out of the CLI's module. The dispatcher, the program that gives each session its sandbox pod, is built as a separate binary and is not part of `ant`.

As for licensing, everything under `sandboxes/` is covered by the Apache License 2.0.